A board-game café keeps its lending shelf in a local database, and the owner wants an agent to tell visitors whether a game is free tonight. Her developer wonders where to upload the lookup function.

It stays in his own program. In Anthropic's Managed Agents (the `client.beta` namespace of the Python SDK), a custom tool is one that the developer's client executes. The session emits an `agent.custom_tool_use` event, the client checks that the call is permitted, runs its own function with `event.name` and `event.input`, and reports the output in a `user.custom_tool_result` event. `call_tool` below is his function.

```python
if event.type == "agent.custom_tool_use" and event.evaluated_permission == "allow":
    client.beta.sessions.events.send(
        session.id,
        events=[{
            "type": "user.custom_tool_result",
            "custom_tool_use_id": event.id,
            "content": [{"type": "text", "text": call_tool(event.name, event.input)}],
        }],
    )
```

A call marked `"ask"` needs approval before it runs, and a denied call is not run.